An app using Claude Platform OAuth (beta) can revoke by token, by connection ID, or by user profile ID. A connection records a link to your app, and a user profile represents one of your customers. Send exactly one of `token`, `connection_id`, and `user_profile_id`, since none or more than one gets `invalid_request`. All three go to the revocation endpoint, `https://auth.claude.com/v1/oauth/revoke`, which follows RFC 7009, token revocation.